A 200K context window and 64K max output identify the older of the two Haiku models that Anthropic serves; the current one, Claude Haiku 5.5, offers 1M and 128K. The model with the smaller limits is Claude Haiku 4.5, the previous generation. It has no `effort` parameter, and developers control its reasoning through manual extended thinking with a `budget_tokens` value.